**Q: Oops. I told Claude to wait for a subagent and it's taking longer than I expected. Am I stuck watching it?**

No, Claude Code lets you get back to work while Claude waits. In the terminal, press **Ctrl+B**. In VS Code, click **Run in background**.

Check one setting if the shortcut seems to do nothing. When the `CLAUDE_CODE_DISABLE_BACKGROUND_TASKS` environment variable is set to `1`, Ctrl+B doesn't move anything to the background, and Claude waits for subagents to finish before it continues. To have waiting available and still keep Ctrl+B, turn fork mode off instead by setting `CLAUDE_CODE_FORK_SUBAGENT` to `0`, then run `claude` again or open a new VS Code conversation.